Farm cooperatives license a tool that sorts field reports into pest, irrigation or equipment. Each co-op chooses its own cloud, so the developer needs a Claude model that can answer without reasoning first wherever it is deployed.

Six models can turn off thinking through the Messages API on every supported platform. Claude Opus 4.8, Claude Sonnet 5 and Claude Haiku 4.5 are available with no effort condition listed. Claude Opus 5, Claude Haiku 5.5 and Claude Sonnet 5.5 qualify only at `high` effort or lower; the first two take `thinking.type` `disabled`, and Claude Sonnet 5.5 takes `between_tools`.

The platforms are the Claude API, Amazon Bedrock, Amazon Bedrock (bedrock-runtime), Claude Platform on AWS, Claude Models on Google Cloud (Anthropic managed and Google managed), and Microsoft Foundry, whether hosted on Anthropic or hosted on Azure. Amazon Bedrock and Azure-hosted Foundry have the shorter model lists, and all six appear on both.